Scanned recipe cards for a family-cookbook digitizer live in the project's own `samples/cards/` folder, and each eval input refers to one by path. The developer's review page shows none of them, because his script accepts only files inside the run's folder.

Claude's eval workflow changes the boundary for an inputs review page, the page on which a user looks over every eval input. Other custom pages require a path from the data to resolve inside the flow directory. On the inputs review, the path must instead resolve inside the directory the inputs came from, here `samples/cards/`.

The remaining conditions stay in force. The target must be a regular file, with no symlink, no `..`, no absolute path and no URL. An input that refers to `card-12.png` within that folder can be read, inlined or linked, while one that refers to `../secrets.txt` cannot.